**Troubleshooting: a cheaper setting lost accuracy, or the score changed between runs**

*Applies to:* agents on the Claude API being tuned by model and effort level against an eval. Evidence comes from the saved run of the Claude Cookbook notebook "Cost Optimization on the Claude API" (August 9, 2026), which tests an insurance-claims agent on ten claims and reports models by family name. All configurations here had prompt caching on.

**Symptom: low effort hurt quality and the bill barely moved.** The notebook saw this on Sonnet. Medium effort passed 10/10 at $494 to $500 per 10,000 tasks. Low effort missed CLM-010 in one trial (9/10, $484) and CLM-008 and CLM-009 in the other (8/10, $519), giving no dependable saving. Opus behaved differently on the same eval: every trial scored 10/10 while cost per task fell from about $0.15 at high effort to about $0.137 at medium and $0.121 at low. Test the effort reduction on the model you plan to use.

**Symptom: the cheapest model misses too many cases.** Haiku cost only about $0.02 per task, or $189 to $200 per 10,000, the lowest in the sweep. It got 7 claims right in its first trial and 4 in its second, both short of the 10/10 bar.

**Symptom: unchanged settings give different scores.** Agent loops are nondeterministic, as the Haiku swing shows. The notebook compares configurations by model, effort and caching, with two trials for each cached one, and records for every trial:

- passes and request count
- cost per task and per 10,000 tasks
- which eval cases were missed

For production, add trials until neighbouring configurations stop swapping rank.